**I'm trying to debug prompt caching with Claude. Is there a diagnostics feature, and which beta header turns it on?**

The feature is cache diagnostics, and no beta header is involved. It is generally available on the first-party Claude API, where you opt in by including the `diagnostics` object in your request.

Availability is narrower elsewhere. Amazon Bedrock and Google Cloud Vertex AI don't support cache diagnostics, even though prompt caching itself works on both. Claude Platform on AWS and Microsoft Foundry are unconfirmed, since the docs page for the feature lists neither. If you deploy on one of those two, test a request with the `diagnostics` object before you depend on it.